The attach action for a customer-managed encryption key (CMEK) links a key from your key management service to a Claude workspace. On Claude Enterprise, the equivalent step is adding the key to the organization. Data written after the key takes effect is then protected by it. On Claude Platform, the action also locks the workspace's data retention setting. There is no undo: an attached key can't be removed, and it can't be replaced.